**Four mistaken beliefs about Claude for Foundation Models**

Developers meeting this beta Swift package, which offers Claude as a server-side model in Apple's Foundation Models framework on the OS 27 betas, can draw wrong conclusions from its name. Here are four, each with its correction.

**"Apple relays the traffic."** Apple has no place in the request path. The app sends its requests straight to the Claude API, and neither the prompts nor the responses are visible to Apple.

**"Since the framework is Apple's, Anthropic sends no bill."** The charges land on the developer's Anthropic account, and standard API pricing applies. For that reason the organization must have credit available or a billing method that is active.

**"Using Claude means learning a new session API."** The package adapts Claude to the framework's `LanguageModel` protocol. Code therefore talks to Claude through `LanguageModelSession`, the same class of API that drives Apple's on-device model:

```swift
let session = LanguageModelSession(model: ClaudeLanguageModel(name: .opus5_5, auth: auth))
let response = try await session.respond(to: "Explain tidal pools to a ten-year-old.")
```

Here `auth` is the credential that the app has configured. Streaming, guided generation and tool calling work the same way as they do for the on-device model, just like `respond(to:)`.

**"This is a Swift client for the whole Messages API."** Its scope is narrower. What it makes public is the Foundation Models provider conformance and supporting types for configuration and reporting, among them `ClaudeLanguageModel`, `ClaudeModel`, `AuthMode`, `ClaudeServerTool` and `ClaudeServerToolActivity`. Direct work with the Messages API in another language is the job of the Client SDKs.